A climbing gym wants members to ask a chat assistant about open classes. Its backend has a function titled "Class Schedule v2.1", and the developer needs to present it to Claude Opus 5.6.

In a Claude API request, that means a client tool definition in the top-level `tools` parameter. A definition has a `name`, a detailed plain text `description`, and an `input_schema`, which is a JSON Schema object for the expected parameters.

The existing title can't serve as the name. Names must match `^[a-zA-Z0-9_-]{1,128}$`: letters, digits, underscores and hyphens, up to 128 characters, so the spaces and the dot have to go.

```json
{
  "name": "class_schedule_v2-1",
  "description": "Lists climbing classes with open places on a given day. Use it when a member asks what they can join. It does not make bookings.",
  "input_schema": {
    "type": "object",
    "properties": {
      "day": { "type": "string", "description": "The weekday, e.g. Monday" }
    },
    "required": ["day"]
  }
}
```